**Q: I heard that at IDC it's product managers, and not only engineers, who use Claude Code. True?**

True. Anthropic's October 28, 2026 article reported that IDC's product managers used Claude Code to build working prototypes before engineering started. That practice cut the time it takes a feature to reach engineering from months to weeks. IDC's engineers used Claude Code in a different way, to run tests in parallel. The article also said that a code review that once filled five days was done in about 30 minutes. Both uses appear in its account of how IDC builds and tests software with Claude.